Archiving a Reply.io sequence and changing its owner are described as high-impact actions, and one Claude marketplace listing says that Claude asks the user before carrying out actions of that kind, "so nothing big happens without your OK." The claim is the listing's own and concerns use of its plugin, Reply.io MCP for Claude, which runs Reply.io outreach from Claude.